# Decision Guide: Which Route Should You Use to Link a Cloud Account to Anthropic?

A linked cloud account is an AWS account, Google Cloud project, or Azure subscription that you have proved you administer, so that the Anthropic programs you are approved for can apply there. The route depends on your situation.

**Use the standard link in the Verification Portal**, where organizations request Anthropic's programs, if any of these is true:

- You use Claude through AWS, Google Cloud, or Microsoft Azure and want an Anthropic program to apply there.
- You are starting to use Claude in another account, project, or subscription that needs the same programs.
- You send user profile IDs from Claude Models on Google Cloud (Google managed) or Amazon Bedrock.

**Leave the link to your Anthropic account team** if your own customers use Claude through your product on Claude in Microsoft Foundry. Don't link the Azure subscription yourself in that case. The account team links your Foundry organization instead.

**Start the link from AWS** if you want Enterprise Frontier Safeguards (EFS) or zero data retention (ZDR) on Amazon Bedrock. EFS has its own procedure, and so does ZDR for your end customers. For ZDR for your company's own use, ask your account team how to start.

**Talk to your account team before linking** if the account already has ZDR or a data retention exemption, or if you offer ZDR to end customers. The standard setup opens with a step to check for reasons to wait.

Whichever route fits, confirm that the platform offers the program you want. A link can't make a program work where it isn't offered, and the Claude Help Center lists the platforms that offer the Cyber Verification Program.